User profiles solve an attribution problem in the Claude API. An end customer, meaning a customer who uses Claude through your product or platform, sends requests that arrive at Anthropic under your organization. A user profile gives Anthropic a way to tell that customer's requests apart from your own and from every other customer's. The customer behind a profile can be a person or a company.